**Q: `/diff` in Claude Code says my terminal is too narrow. Any way to see changes in a small window?**

Under the fullscreen layout, a terminal under 110 columns gets a line asking for a wider one, and nothing opens. Without that layout, which is the case with the setting below, the pane opens inline at any width.

```
CLAUDE_CODE_NO_FLICKER=0
```

The inline form takes the shape of a dialog. It shows five file rows at a time around the selected one, which is marked `❯`. Enter shows that file's hunks alone. Escape backs out to the list and then closes the dialog, leaving `Diff dialog dismissed`.